**`ant beta:agents list` with a three-field projection**

```sh
ant beta:agents list --transform '{id,name,model}' --format jsonl
```

This `ant` CLI command lists agents, a beta Claude API resource, as JSON Lines. The GJSON path `{id,name,model}` runs on each agent and keeps just those three fields. `jsonl` is the format to use when scripts read lists, because the `yaml` form of lists changes in `ant` 2.17.0 to one YAML list. List endpoints auto-paginate, and `--max-items` caps the total.